With backends in Go and Java, a bike-share operator has several agents on Claude Managed Agents (beta, header `managed-agents-2026-04-01`). A developer wants a quick test for which ones the Claude API might start refusing.

The Claude API restrictions concern cloud sandboxes with `limited` networking, and they apply when two things are both true. First, the allowed-host setting lets code in the sandbox reach `api.anthropic.com`. Second, that code calls the Claude API.

The setting's spelling depends on the SDK language, so a single text search can miss it:

- `allowed_hosts` is the general name.
- `allowedHosts` is used in Java and PHP.
- `AllowedHosts` is used in C# and Go.

For this operator, that means searching the Go services for `AllowedHosts` and the Java services for `allowedHosts`. Wherever the list opens `api.anthropic.com`, the developer then inspects the sandbox code for Claude API calls.